# Why MCP Has an Enterprise-Managed Authorization Extension

The Model Context Protocol (MCP) normally leaves authorization to the individual. In a standard deployment, every user separately grants an MCP client permission to reach each MCP server. Consumer applications are well served by this arrangement, because each person decides what may touch their own data.

Inside a company, the same user-driven model produces friction and security gaps in four places:

1. **Knowledge burden.** Employees end up having to learn the authorization details of every MCP server the organization uses.
2. **Inconsistent policy.** When each user authorizes on their own, security teams cannot apply one consistent set of access rules.
3. **Slow onboarding.** A new hire must authorize dozens of services by hand.
4. **Scattered offboarding.** Removing a departing employee means revoking access at each service, one at a time.

The Enterprise-Managed Authorization extension, identified as `io.modelcontextprotocol/enterprise-managed-authorization`, addresses these problems by moving the decision to the identity provider (IdP) that the organization already runs. The IdP is the system that authenticates employees with their corporate identity. Under the extension it becomes the authoritative decision-maker for MCP access: it determines which MCP servers an employee may use and under what conditions, and it grants or refuses access according to organizational policy.

The practical change concerns who does the work. Rather than having every employee approve every MCP server individually, the IT or security team maintains access policies in a single place, and those policies govern MCP server access across the organization.